**When does the `ant` CLI need `--beta` for EFS?**

*I registered a bucket with `ant` and never passed a beta flag. Same for attaching it to a workspace?*

No. For customer-owned storage in Enterprise Frontier Safeguards (EFS, beta), the `ant` CLI sends your credential and the `anthropic-version` header for you. On requests for an External Storage, which is Anthropic's record of your bucket, it also adds `anthropic-beta: efs-2026-10-01`.

Workspace requests that set `inference_data_privacy`, such as attaching or detaching storage, don't get that beta header. Add it to the command yourself:

```bash
--beta efs-2026-10-01
```

The Anthropic SDKs split the same way: automatic on External Storage requests, while you pass `efs-2026-10-01` to the SDK on those workspace requests.